**Exporting Cowork usage data without prompts or responses**

*Q: We only want usage metadata from Cowork in our OpenTelemetry collector, no conversation text. Is unticking the boxes in admin settings enough?*

Use three steps together:

1. Save an empty **Content capture** selection in **Organization settings > Data and privacy**, if your organization's settings show the checkboxes.
2. Deploy the device key `otlpContentCapture` with the value `[]` to each device.
3. Keep each device on Claude Desktop 1.26832.0 or later, which follows both settings.

Write the key's value as the two characters `[]`, since Claude Desktop reads an empty string as if the key weren't set. Chats and sessions that already started can carry content for longer.